# Reference: The Bundled CLI in the Claude Agent SDK for Python

Wheels of `claude-agent-sdk` ship with the Claude Code CLI inside them. Several parts of the repository anthropics/claude-agent-sdk-python deal with that bundled binary.

**Its version.** The bundled CLI has a version number separate from the SDK's own.

| Version | Stored in | Updated by |
|---|---|---|
| SDK | `pyproject.toml`, `src/claude_agent_sdk/_version.py` | `update_version.py` |
| Bundled CLI | `src/claude_agent_sdk/_cli_version.py` | `update_cli_version.py` |

Both numbers are semver, `MAJOR.MINOR.PATCH`. Git tags are written `vX.Y.Z`.

**Its packaging.** All release-related scripts are kept in `scripts/`, including the two updaters in the table. `download_cli.py` fetches the Claude Code CLI binary for the current platform. `build_wheel.py` downloads the CLI binary, builds the wheel, and retags it with platform-specific tags.

**Its pre-merge check.** The workflow `build-wheel-check.yml` does a dry run of the whole build matrix and verifies that every wheel has the bundled CLI in it. It is triggered by pull requests that touch the build scripts, `pyproject.toml`, or the publish workflow, so the verification happens before merge.

**Its absence.** The sdist (source distribution) contains no bundled CLI. This matters when a wheel is dropped from a release for exceeding PyPI's per-file limit: `pip install` on that platform receives the sdist, and the SDK then uses a Claude Code that was installed separately.